The README for Claude for Law School Clinics sets four ethical and confidentiality preconditions that a clinic must confirm with its supervising attorney and the school's IT / ethics office before using the Anthropic plugin on real client matters. They concern the Claude account tier and its data policies, client consent and disclosure, handling of privileged and confidential material, and practice areas with heightened confidentiality. The README says "Do not skip this step." The cold-start interview, `/legal-clinic:cold-start-interview`, records these decisions as Part 0, ahead of all other configuration.